**Troubleshooting single sign-on on a self-hosted Claude Managed Agents server**

This entry covers callers who authenticate with a token from an OpenID Connect (OIDC) identity provider. The provider is configured as an issuer entry under `auth.issuers` in the server's settings file.

**Confirming that a token was used.** The token belongs in the header `Authorization: Bearer <token>` and works on the routes that take the server API key, the server's shared default credential. When a token authenticates a request, the log shows `auth=oidc` along with the issuer's `name` and the subject (`sub=`).

**The response is `401`.** The token failed a check. Search the server log for `oidc token`, and that line states the reason. Two settings are worth comparing with the token: `issuer_url` must equal its `iss` claim, and its `aud` claim must carry a value listed in `audiences`.

**The response is `403` and the log says `token holds no role`.** None of the token's groups matches an entry in `roles`, the list that maps groups to `admin`, `developer`, or `user`. Compare the groups in the token with the entries.

**Only some Microsoft Entra ID users get that `403`.** Entra ID drops the `groups` claim for a person who belongs to many groups, which leaves nothing to match. Either configure Entra ID to emit just the groups assigned to the application, or assign app roles and set `groups_claim: roles` in the issuer entry.

**Sign-in works, but older agents have vanished.** This is expected for a `developer` or `user`. Those roles see only their own resources, so anything created by others, or with the server API key before single sign-on was on, is missing from lists. Fetching it by ID gives the unknown-ID answer. These roles also have no way to share resources with a caller or group.